**Q: Surely `relay authenticated` proves the traffic goes through our forward proxy? I want to drop the direct route to Anthropic from our Claude Enterprise MCP tunnel's Helm egress policy.**

It doesn't prove that. A tunnel client without the forward proxy's address connects directly, passes that log check, and then loses its connection once the direct route closes.

After the rollout ends and `kubectl -n mcp-tunnel get pods -l app.kubernetes.io/component=gateway` shows no old pod, run `doctor` on each listed pod:

```bash
kubectl -n mcp-tunnel exec <pod> -c tunnel-client -- \
  /tunnel-client doctor --config /etc/tunnel-client/config/tunnel-client-config.yaml
```

A pass means that both `relay.anthropic.com` hostnames have a `path` line naming the forward proxy and an `auth` line starting with `OK`. The `path` lines start with `SKIP`, which is expected. Keep the direct route until every pod passes. Substitute your install name for `mcp-tunnel` if it differs.